# You.com from search box to productivity engine: a timeline

**Origins.** You.com grew out of the vision of two AI researchers. Anthropic's customer story on the company describes Richard Socher as the fourth most-cited researcher in Natural Language Processing (NLP) and as the former Chief Scientist at Salesforce. His partner, Bryan McCann, previously led AI research at Salesforce and was You.com's CTO when the story was written. Early in their careers, both recognized that large language models (LLMs) could re-imagine online search, where billions of questions were being asked daily. McCann recalled: "We were looking at the search box as the starting place people go whenever they need something, want something, or want to do something. We saw a huge opportunity for impact if AI could better understand their search motivation."

**2021.** According to Anthropic's story, You.com became the first to integrate LLMs into a search context. The starting point was code generation for developer queries.

**December 2022.** The story credits You.com with a second first: connecting an LLM to live web access. Users received up-to-date, verifiable responses with citations.

**At the time of the story.** You.com had moved far beyond its search engine origins into what the story calls a "productivity engine." It used LLMs, including Claude, to help millions of knowledge workers and businesses conduct research, solve complex problems and automate workflows with AI agents.